**Q: I figured the credentials for our Claude Enterprise MCP tunnel were set once and good forever, with nothing capped. True?**

No on both counts. Credentials for MCP tunnels in Claude Enterprise have defined lifetimes, and the feature also has defined maximums. Anthropic publishes both, so look up the values for the credentials that your install uses instead of assuming they never lapse. One lifetime matters if you still run a research preview tunnel whose page shows "This is a beta tunnel": its server certificate expires after 90 days. Until you replace that tunnel, check that certificate renewal runs on your Helm or Docker Compose install.